The privilege-log-review skill, part of the litigation-legal plugin in Anthropic's claude-for-legal repository, states its purpose in terms of how a privilege log divides. In its account a log holds three kinds of entries: those that are obviously privileged, those that are obviously not, and those that need thought. The skill sorts out the first two kinds. The third kind is left to the attorney, whose time then goes entirely to those entries.